**Q: So here's a strange one. I copied an employee's Claude Desktop data to a new device, we manage everything in the Enterprise Admin Console, and now the account menu shows some other organization's name. I was going to have her just switch orgs in the menu. Good enough?**

Check one thing before that. When Claude Desktop on third-party (3P) shows another organization in the account menu after a copy, first look for a managed profile that keeps the device off the admin console. If you find one, remove it. Then have the employee relaunch Claude Desktop and sign in if the app prompts her. Choosing your organization from the account menu is the fix for the other case, where no such profile exists.